A math homework helper in C# rebuilds its chat history by copying only the visible text from each Claude reply. It calls the beta endpoint with compaction, the Claude API's beta context management feature, so replies can also contain compaction blocks and thinking blocks. The text-only copy drops them.

The Anthropic C# SDK lets the whole reply go back by wrapping each block's JSON, which keeps thinking and compaction blocks intact. The wrap is needed because a response `BetaContentBlock` can't be assigned to the request type `BetaContentBlockParam`.

```csharp
using System.Linq;
using Anthropic.Models.Beta.Messages;

BetaMessage resp = await client.Beta.Messages.Create(betaParams);
messages.Add(new BetaAssistantMessageParam
{
    Content = resp.Content.Select(b => new BetaContentBlockParam(b.Json)).ToList()
});
```

The `using System.Linq;` line supplies `Select` and `ToList`. `BetaAssistantMessageParam` records the reply as the assistant's turn in `messages`.